Every time a new Claude model appears, the model picker in a museum's exhibit-label editor goes stale until someone edits a constant and redeploys. The editor is a C# application, and its maintainer would like the picker to fill itself at startup.

The Models API in Anthropic's C# SDK returns the available models, so the list can come from the platform itself. `client.Models.List()` returns one page of results. Calling `Paginate()` on that page yields the models across all pages, and `await foreach` walks through them:

```csharp
var page = await client.Models.List();
await foreach (var m in page.Paginate()) { Console.WriteLine(m.ID); }
```

Here `client` is an `AnthropicClient`. Each model's identifier is in the `ID` property, with both letters capitalized. The editor can add each `m.ID` to its picker in place of the `Console.WriteLine` call.